# Configuration review: device keys for a Claude Desktop rollout

An Enterprise organization has uploaded its own unsigned desktop extension (a local MCP server packaged as an `.mcpb` file) and wants members to install it from the directory. IT proposes these device keys, which a device management tool installs on each computer:

| Key | Proposed value |
| - | - |
| `isDesktopExtensionEnabled` | `true` |
| `isDesktopExtensionDirectoryEnabled` | `false` |
| `isDesktopExtensionSignatureRequired` | `true` |
| `developerModeEnabled` | `false` |

**Rows 2 and 3 defeat the goal.** Members can install an uploaded extension only if neither `isDesktopExtensionEnabled` nor `isDesktopExtensionDirectoryEnabled` is `false`. Requiring signatures also means the extension has to be signed. Remove the `false` on the directory key, and either sign the extension or drop the signature key.

**Row 1 affects a later block.** If an Owner turns on **Block all desktop extensions** (Enterprise, beta, Claude Desktop 4.29.0 or later), a computer that already has `isDesktopExtensionEnabled` follows the key on whether extensions work, even with the value `true`. The directory would stay hidden there unless `isDesktopExtensionDirectoryEnabled` is `true` as well. Leave row 1 unset if the block should decide.

**Row 4 does less than it may appear to.** Setting `developerModeEnabled` to `false` makes the developer tools and the option to install an unpacked extension unavailable. Any unpacked extension already installed keeps working.

**Compare with setting nothing.** When a computer that signs in to claude.ai has none of the four keys, the organization settings govern what members can install on it, and unsigned extensions are allowed.